**Q: Official Claude Managed Agents cookbooks: where are they, and what format?**

According to the example bank of the launch-your-agent skill, collected 2026-06-14, they live in the `managed_agents/` folder of the anthropics/claude-cookbooks repository on GitHub and are rendered on platform.claude.com/cookbook. They are Python notebooks. Alongside the notebooks you get example data, a `utilities.py` file with helpers such as `stream_until_end_turn`, and five integration subfolders:

```
slack/
sentry/
linear/
cma-mcp/
self_hosted_sandboxes/
```

The example bank notes that live sources win over its own listing, so the repository itself is the authority if the two disagree.